**Does "only" plus my organization's name mean internal use?**

*My app's **Who can link** setting shows our organization's name followed by "only." I read that as "our own people can link." Why did my teammate get `access_denied`?*

That setting shuts out everyone, your teammates included. Nobody can link a Claude Platform OAuth app (beta) while **Who can link** reads "only" after your organization's name, and your redirect URI receives `error=access_denied` with your `state` value. The `error_description` reads `the user declined the request`, which hides the real cause. To fix it, open the app's **Settings** tab, select **Any Claude user**, and click **Save changes**. Then send the person to approve with a new pushed authorization request.